# Incident Review: A Night of False Alarms from Thread Events

This illustrative review covers an alerting rule on a multiagent session in Claude Managed Agents (beta). In such a session a coordinator agent delegates to other agents, and each agent runs in its own thread, a context-isolated event stream.

**What happened.** The rule paged an engineer whenever the session stream carried `session.thread_status_rescheduled` or `session.thread_status_terminated`. It fired repeatedly overnight, yet all the work finished.

**First cause: retries counted as outages.** `session.thread_status_rescheduled` reports that a thread hit a retryable error and is rescheduling. An error that cannot be recovered from is reported differently, as `session.thread_status_terminated`. The rule also ignored `session.thread_status_running`, which signals that a thread started activity.

**Second cause: ordinary endings counted as crashes.** Termination has harmless causes as well as fatal ones. The team's cleanup job archived finished threads, and archiving terminates a thread. The coordinator also had an advisor, a model it can consult mid-turn, and an advisor consultation thread terminates when its consultation ends.

**Third cause: alerts without context.** The alerts named only the session. All five lifecycle events (`session.thread_created`, `session.thread_status_running`, `session.thread_status_idle`, `session.thread_status_rescheduled` and `session.thread_status_terminated`) carry `session_thread_id` and `agent_name`, and the rule discarded both.

**Changes made.**

1. Rescheduling is logged and no longer pages anyone.
2. On termination, the service retrieves the thread with `GET /v1/sessions/{sid}/threads/{tid}`. It skips the alert if `archived_at` is set or if `agent` has the form `{"type": "advisor", "model": ...}`.
3. Each alert includes the thread id and agent name.
4. The service stores `workflow_run_id` from `session.thread_created`. A thread started by a dynamic workflow run, which handles work with many pieces, carries the run's id there, and every other thread carries `null`. Alerts for one run are now grouped together.